Label copy for a craft brewery's seasonal beers comes from a queue worker written in Python. When a Claude API call fails, the worker must decide whether to put the job back in the queue for later or show the reason to a person.

In the Anthropic Python SDK, `anthropic.APIStatusError` supplies what that decision needs: `e.status_code` and `e.message`. Its handler goes after the more specific ones, such as `RateLimitError`. A `status_code` of 500 or above is a server error, so the job is retried later. Any other status is reported as an API error using `e.message`.

```python
import anthropic

client = anthropic.Anthropic()
try:
    response = client.messages.create(
        model="claude-opus-5-6",
        max_tokens=1024,
        messages=[{"role": "user", "content": "Label copy for a smoked porter."}],
    )
except anthropic.RateLimitError:
    print("Rate limited")
except anthropic.APIStatusError as e:
    if e.status_code >= 500:
        print(f"Server error ({e.status_code}); requeue for later")
    else:
        print(f"API error: {e.message}")
```